Halfway through a long literature review, the laptop running a researcher's Ruby client goes to sleep and loses the agent's feed. On waking, the client must rejoin without handling the same event twice.

Claude Managed Agents supports this by combining the live stream with the session's event history. In the Ruby SDK, open `stream_events` first so that it buffers while the history loads. Next, gather past event IDs into a `Set`. Then tail the stream, skipping known IDs and recording new ones.

```ruby
require "set"

stream = client.beta.sessions.events.stream_events(session.id)

seen_event_ids = Set.new
client.beta.sessions.events.list(session.id).auto_paging_each { |past| seen_event_ids << past.id }

stream.each do |event|
  next if seen_event_ids.include?(event.id)
  seen_event_ids << event.id
  puts event.type
end
```

The stream comes first because it only delivers events that occur after it opens. Paused tool calls still need answers after rejoining, including an unanswered `ask` in the history.